**Briefing: Where Safety and Oversight Topics Sit in the Protocol Outline**

*Subject:* the table of contents that the clinical-trial-protocol skill (Anthropic's anthropics/healthcare repository) tells Claude to reproduce exactly in its protocol foundation step. That step writes Sections 1 to 6, but the table also lists the later sections described here.

*Stopping and leaving.* Section 7 has headings for Discontinuation of Study Intervention, Participant Discontinuation/Withdrawal from the Study, and Lost to Follow-Up.

*Assessments.* Section 8, Study Assessments and Procedures, runs from 8.1 Efficacy Assessments and 8.2 Safety and Other Assessments to 8.3 Adverse Events and Serious Adverse Events and 8.4 Unanticipated Problems. The last of these defines unanticipated problems (UP), then covers UP reporting and reporting UPs to participants.

*Adverse events.* Section 8.3 holds nine subsections. The first two define adverse events (AE) and serious adverse events (SAE). Classification of an adverse event comes third, and the fourth addresses the time period and frequency for event assessment and follow-up. AE reporting, SAE reporting and reporting events to participants occupy 8.3.5 to 8.3.7. Events of special interest and reporting of pregnancy close the list.

*Oversight.* Twelve subsections fall under 10.1 Regulatory, Ethical, and Study Oversight Considerations. In order, they are the informed consent process, study discontinuation and closure, confidentiality and privacy, future use of stored specimens and data, key roles and study governance, safety oversight, clinical monitoring, quality assurance and quality control, data handling and record keeping, protocol deviations, publication and data sharing policy, and conflict of interest policy. Section 10 finishes with 10.2 Additional Considerations, 10.3 Abbreviations and 10.4 Protocol Amendment History.